**How to keep a life sciences AI pilot reviewable from the start**

These steps come from Anthropic's Enterprise AI Transformation Guide for Life Sciences, which combines a readiness self-assessment (the Life Sciences AI Adoption Index) with a 90-day pilot roadmap.

1. **Rate your regulatory and compliance readiness.** The lowest level of the Index describes reactive, manual controls and AI outputs that are not audit-ready. The middle level has an established validation program, regular audits and basic 21 CFR Part 11 compliance. The highest has proactive controls, automated audit trails and AI outputs validated for submission.
2. **Write the guardrails during Days 1–30.** Document access controls, review requirements and escalation paths, so that compliance and quality teams can approve the pilot before the first login.
3. **Fix the measures before launch.** Decide which adoption, efficiency, quality and satisfaction metrics you will follow weekly, and capture a baseline that makes improvement measurable.
4. **Bring regulatory specialists in as first users.** Recruit them alongside respected scientists, include a few thoughtful skeptics, and give the whole group a direct line to the project team.
5. **Put a human reviewer on every output in Days 31–60.** The pilot operates inside real studies and submissions, not sandboxes. Look at the adoption, efficiency and quality figures every week so that you can still correct friction.
6. **Assemble the validation record while the pilot runs.** This record consists of audit trails, review evidence and change documentation, and the guide advises collecting it as you go instead of reconstructing it later.
7. **Hold structured feedback sessions in the same period.** Note what users route around, what surprises them, and what they would protect if the tool disappeared tomorrow.